**I'm sizing a budget for a Claude agent. Late requests carry around 13k input tokens each, so do I allow 13k per step?**

Payload size can overstate the charge considerably. Anthropic's example has a request of just that size: request 3 sends roughly 13,000 input tokens, made of the full history plus a second tool result, yet only 7,200 count against the task budget (1,200 for the new tool result and 6,000 for Claude's text). Request 2 shows a smaller gap, with about 7,800 sent and 6,800 counted. History that Claude has already seen in the turn isn't charged again. Base your estimate on new content plus generated tokens. Task budgets are a Claude API beta requiring the `task-budgets-2026-03-13` header.